**My JSON is valid, all the tag names are right, and a big project tags update still gets a `400` without any error code. What else can cause that?**

Size is a likely suspect. For the Claude Admin API's project tags endpoints (beta), two limits can produce a `400` with no error code: the limit on tag keys in one request, and the limit on tags on one project. Count the keys you're sending, then count the tags the project would hold. The same kind of `400` also results from a malformed body or a malformed query parameter, so recheck the query string too. Finally, confirm that the ID has a prefix that the endpoint expects; the ID in a classic project's URL doesn't.